# Troubleshooting Claude API streams and long requests in Rust

These entries cover the Claude API Rust SDK.

## `create()` fails and no request goes out

**Check:** the value of `max_tokens`. When it exceeds 21,333 and the timeout is at its default, the non-streaming `create()` call fails before the request is sent.

**Fix:** keep the limit and switch to streaming. The limit is still set on the params, which are then passed to `create_stream`:

```rust
let params = params.max_tokens(64000);
let mut stream = client.messages().create_stream(params).accumulate().await?;
let message = stream.final_message().await?;
```

## The stream stops partway with an API error

**What you see:** some events arrived normally, and then the stream reported an error. An API error that happens in the middle of a stream is represented as `anthropic::StreamError::Event`.

**Fix:** call its `kind()` method to inspect the kind of error, and decide from there how the program should respond.

## The failed stream was not attempted again

**Cause:** this is the SDK's behavior. It performs no retry once a stream has started.

**Fix:** if another attempt is wanted, write it into your application. Bear in mind that any text already printed from the failed stream remains on the user's screen.

## Streamed text does not appear as it arrives

**Check:** whether stdout is flushed after each text delta, the fragment of text that an event can carry.

**Fix:** add `use std::io::Write;` and follow every print with a flush:

```rust
print!("{text}");
std::io::stdout().flush()?;
```